# Code review: a Claude Code hook script under the HIPAA configuration

A developer submits this shell script, which Claude Code runs as a hook in the terminal. The organization has the HIPAA configuration applied (the comments hold for the unified or the earlier one unless noted).

```bash
#!/bin/bash
if [ -z "$ANTHROPIC_API_KEY" ]; then
  echo "missing key" >&2
  exit 1
fi
curl -s "$STATUS_URL" > status.txt
git push origin HEAD
```

**The key check.** This script will exit here. With the HIPAA configuration applied, Claude Code removes the credentials it uses to reach Anthropic from the environment of the hooks, shell commands, and MCP servers it starts. `ANTHROPIC_API_KEY` is one of them. Switching to `ANTHROPIC_AUTH_TOKEN` won't help, because it is removed too.

**The `curl` line.** The WebFetch tool is off in the terminal under this configuration (web search still works), and it is off in cloud sessions too. That restriction doesn't reach this line: programs that Claude Code starts on a developer's computer keep the developer's access while WebFetch is off.

**The `git push` line.** If the key check is deleted, the push goes out with the developer's own GitHub access. The HIPAA configuration doesn't remove GitHub or cloud provider credentials. The organization's Business Associate Agreement (BAA) with Anthropic doesn't cover data sent to GitHub or to another service this way.

**If this work moves to a cloud session.** Cloud sessions, available only under the unified HIPAA configuration on Claude Enterprise, apply stricter push rules. A push to a github.com repository is refused when the repository is public, or when no Claude GitHub App installation that the organization linked under **Git providers** covers it.